**Reviewing competitors' engineering choices with a subagent**

Understanding how competitors build their products takes four kinds of review in Anthropic's example: reading public repositories and technical documentation, assessing architecture patterns and the technology stack, evaluating approaches to scalability and performance, and naming technical strengths and limitations. The output is supposed to be actionable and to inform product decisions. The agent given this prompt works with these tools:

```
tools: Read, Bash, Grep
```

Anthropic named it `technical-analyst`. It is one of two sample subagents in the competitive-analysis research agent described in "Skills explained," published March 5, 2026.